A pre-built view or materialized view might simplify a query, and a table's partitioning or clustering keys affect its performance. Claude is told to look for both before writing SQL, after first searching for relevant tables and inspecting their column names, types and relationships. These four checks depend on a data warehouse MCP server, which gives Claude direct access to the warehouse, being connected. They form the schema discovery step of the `/write-query` skill in Anthropic's Data Analyst plugin.